Every scope that a Claude Tag Google service-account connector requests must also be listed on the Google side before Claude can read Workspace data from Drive, Calendar, Gmail, or Docs. An admin who typed `https://www.googleapis.com/auth/drive.readonly` into **Scopes** lists that scope along with any others entered, and an admin who left the field blank lists `https://www.googleapis.com/auth/cloud-platform`. The list belongs in the Google Admin console, in the service account's domain-wide delegation entry.